**Filling a missing domain in a company data skill**

When an analyst's existing data analysis skill lacks context on a domain such as marketing or finance, the gap is filled by writing a new file, `references/[domain].md`, from the domain template. Before writing it, Claude is instructed to locate that domain's tables with the warehouse's schema tools, written as `~~data warehouse`, and to question the user about the domain. This sequence is Step 3, named "Targeted Discovery", of Iteration Mode in data-context-extractor, a skill in the data plugin of Anthropic's anthropics/knowledge-work-plugins repository.